The `Active matter:` line is the single source of truth for which matter is active in Anthropic's litigation-legal plugin. It appears under `## Matter workspaces` in the practice-level CLAUDE.md, the plugin's practice profile. When a user switches matters with the `matter-workspace` skill, that line is what gets edited, and the plugin keeps no separate state file.